A weekend hackathon is nine days away, and Ifeoma plans to build a lost-and-found matcher for music festivals on the Claude API. She has no Claude subscription yet and intends to buy Claude Max on the morning of the event, hoping its included API credits will fund the build.

That timing would fail. New subscribers to Claude Max, Ultra, or Team can claim the included API credits only after 7 days on an eligible plan, and the plan must be active and in good standing. Subscribing today or tomorrow puts the waiting period behind her before the hackathon begins.

Subscribers who aren't eligible don't see API credits in their claude.ai settings page at all, so a missing **API credits** section under **Settings > Billing** during the first week is expected. If it is still missing once she believes she qualifies, she should contact support.